`credentials.json` is the OAuth credentials file that the Accounting Email Listener, a Python Gmail script in the email-agent demo of anthropics/claude-agent-sdk-demos, needs for setup. To obtain it, create or select a project in the Google Cloud Console and enable the Gmail API under "APIs & Services" > "Library". Then open "APIs & Services" > "Credentials", click "Create Credentials" > "OAuth client ID", and choose "Desktop app" as the application type. Download the result as `credentials.json` and place it in the email-agent directory. The file holds sensitive data and must never be committed to version control.